Slip-occupancy reports at a marina booking service always need the same long briefing to Claude. The developer wants a repeatable route from that briefing to something reusable.

He needs an Agent Skill on Claude Platform: instructions in `SKILL.md` that Claude reads when relevant. Building one with Claude uses "Claude A" as author and "Claude B," a fresh instance with the Skill loaded, as tester. There are seven steps:

1. Finish one report with Claude A by normal prompting, with no Skill.
2. Pick out the context that future reports would reuse.
3. Ask Claude A to create the Skill.
4. Check the draft for conciseness.
5. Have Claude A improve the information architecture, meaning how content is organized.
6. Try the Skill on similar tasks with Claude B.
7. Bring specific observations back to Claude A and iterate.